An operations engineer at a furniture retailer keeps her company's Anthropic setup in Terraform files and wants the link between a Bundle and the support team's Slack channel recorded there too. The Anthropic Terraform provider, which is in public beta, has a resource for this: `anthropic_beta_claude_tag_bundle_target`. Each instance stands for one Bundle attached to one target, and the target is either a single Slack channel or a single Slack workspace.

Because the pairing is one to one, attaching the same Bundle to two channels takes two resource blocks. The provider's documentation also says "More types of target can be added," so Slack channels and Slack workspaces are the targets available now, and the list may grow.